The address ai.up.homes is the endpoint named on the Claude marketplace listing of a plugin for UpHome customers in the European Union. The component that reaches this address is the Uphome Control connector, which ships as part of the read-only UpHome Control plugin. How to connect the connector, and how to answer questions about UpHome projects and buildings with it, is explained by the plugin's "control" skill.